**Q: How long a bibliography should I expect from the clinical trial protocol skill, and where does it get the citations?**

Expect 30-60 references. Step 4 of the clinical trial protocol skill in Anthropic's life-sciences GitHub repository tells Claude to write Section 11, References, at a length of 60-150 lines and to organize the entries by category.

The material comes from the research data gathered in Step 1 of the workflow. That research is why `waypoints/01_clinical_research_summary.json` is among the files required before Step 4 runs. Categories include FDA guidance documents relevant to the indication or intervention and the similar clinical trials that informed the protocol's design, both drawn from that earlier research.